Project attributes like `claude.project.client` appear on a Code session's telemetry in Claude Desktop on 3P when the session runs locally in a folder belonging to a single tagged project that isn't archived. Running over SSH or in WSL removes that inheritance, leaving the session with just the tags set on it (supported from Claude Desktop 19.28495.1). These rules govern how Code sessions pick up a project's usage tags, the beta labels that administrators define to track cost.